Claude Sonnet 5.5, whose model ID is `claude-sonnet-5-5`, can skip the reasoning that it would otherwise do at the start of a Messages API turn. The request sets the thinking type to `between_tools`, and this works only when effort is `high` or lower. There is a trade-off: progress updates are still delivered as thinking blocks, so the response is not guaranteed to be free of that block type. In the Python SDK:

```python
model="claude-sonnet-5-5",
thinking={"type": "between_tools"},
```